An unattended agent's log needs to stay short while still showing which tools the agent reached for. The Claude Cookbook's scheduled repository reviewer (Claude Agent SDK, Python, published August 26, 2026) meets both needs inside `async for message in query(prompt=prompt, options=options)`. Text from an `AssistantMessage` is stripped, skipped when empty, and otherwise shortened by a helper named `clip` before printing. Tool calls are not printed as they stream; their names go into a list of attempted tools. The function holding this loop is `run_review`.

```python
for block in blocks:
    match block:
        case TextBlock(text=text):
            line = text.strip()
            if line:
                print(f"[{label}] {clip(line)}")
        case ToolUseBlock(name=tool_name):
            outcome.tools_attempted.append(tool_name)
```